A ferry operator's marketing team supplies an 800-character blurb for the new timetable plugin, along with the title "Harbor Timetable Assistant." The developer pastes both into the plugin's settings file, using the title as the identifier, and the upload returns `400`.

An upload to the Claude Enterprise Plugins API needs exactly one manifest, at `.claude-plugin/plugin.json`, and it must declare `name`. That value allows lowercase letters from any alphabet, digits, and hyphens, up to 64 characters. Uppercase letters, spaces, underscores, and other punctuation are rejected. The title belongs in `displayName`, which holds at most 64 characters, and the blurb must shrink to fit the 500-character cap on `description`:

```json
{
  "name": "harbor-timetable-assistant",
  "displayName": "Harbor Timetable Assistant",
  "description": "Answers questions about sailing times and routes."
}
```